A teardown tracker for a discontinued trivia-quiz product has two rows for its old Amazon S3 bucket: "no longer used" and "being removed." The developer polls the Admin API and gets `draining` in both cases, so the tracker can't tell them apart.

One more field separates them. For customer-owned Amazon S3 storage with Enterprise Frontier Safeguards (EFS, in beta), `draining` means that at least one workspace used the bucket before and none uses it now. When `status.type` is `draining`, `status` also includes `removal_started`. Its value is `true` once a delete has begun, and the Claude Console then labels the bucket **Deleting**, a state in which the storage destination can't be used. The tracker should move the bucket to "being removed" when `removal_started` is `true`. While the bucket is **Draining**, the team keeps it and keeps Anthropic's access to it.